The earnings-analysis skill, in the earnings-reviewer plugin of Anthropic's financial-services repository, assigns each part of its earnings update report to fixed pages:

- Page 1: earnings summary with rating, price target and key takeaways
- Pages 2-3: detailed results analysis
- Pages 4-5: key metrics and guidance
- Pages 6-7: updated investment thesis
- Pages 8-10: valuation and estimates
- Pages 11-12: appendix, which is optional